An organization that wants one OpenTelemetry collector to cover everything, with no list of workspaces to maintain, can configure a Claude API telemetry destination (beta) that way. Coverage then extends to workspaces made later, to archived workspaces and to the default workspace. This mode takes no `workspace_ids` and holds no list. It is chosen with `"workspaces": {"type": "all"}` in the body of `POST /v1/organizations/telemetry_destinations`.